**Design note: what a SIEM pipeline can expect from Security posture events**

The pipeline ingests `org_security_control_attestation_updated` activities from the Compliance API's Activity Feed into a security information and event management (SIEM) system. These activities describe changes to attestations, the positions an organization records for security controls on the Security posture page. The design treats them as a record of changes with known gaps.

**Silence proves nothing.** A missing activity does not show that nothing changed. Changes made before the feed began recording these activities for the organization are never added later, and neither are changes made while the Compliance API was off. Rarely, a change of any kind goes unrecorded. The pipeline therefore takes current results from the Security posture results endpoint. A join between the two must tolerate unmatched rows, since that endpoint can omit a control that an activity names.

**End dates are tracked locally.** The `review_date` field gives the UTC day, in ISO 8601 date form, when the attestation is due to end, and it is missing if the attestation was cleared or saved without an end date. Not every end date that arrives gets an activity, so the pipeline compares stored dates with the calendar instead of waiting for an event.

**Lapses are incomplete signals.** A `lapsed` action marks an automatic ending. Manual controls never produce one for their attestations, and some changes that could end an attestation produce none.

**Some questions are out of scope.** The feed does not record every time the Security posture page is switched off or on, so no detection rule is relied on for that. It also does not say whether a control is automatic, manual, or information-only.